`/code-review`, from the code-review plugin in Anthropic's anthropics/claude-plugins-official repository, sets assumptions that apply to all of its agents and subagents. The first reads: "All tools are functional and will work without error. Do not test tools or make exploratory calls." Claude is told to make this clear to every subagent it launches. The second assumption is that a tool is called only if the task requires it. The command's notes add that Claude should create a todo list before starting.